**Q: I'm new to MCP apps and tempted to give every tool a widget. When is one actually worth it?**

Only when a specific signal calls for it, says Anthropic's `build-mcp-app` skill, which notes that most tools are fine returning text or JSON. It lists five cases:

- A form, when a tool needs structured input Claude can't reliably infer.
- A picker or table, when the user must pick from a list Claude can't rank, such as files, contacts or records.
- A confirm dialog, when a destructive or billable action needs explicit confirmation.
- A display widget, for spatial or visual output such as charts, maps, diffs and previews.
- Progress or live status, for a long-running job the user wants to watch.

If none apply, skip the widget. The skill's reasoning is that text is faster to build and faster for the user.